Keeping thinking and tool calls out of users' view when streaming Claude to a browser is a job for the server, which should send the text alone. In the TypeScript SDK, `stream.on("text", ...)` supplies just the text delta strings. The SDK's built-in relay does the opposite: `new Response(stream.toReadableStream())` passes along each event in the stream, thinking and tool calls among them.